A field consultant calls support because she was suddenly signed out of Claude on both her laptop and her phone. The security engineer on duty wants to check which access controls were touched recently.

He queries `GET /v1/compliance/activities` in Anthropic's Compliance API. `org_user_trusted_devices_revoked` fits her symptom: an organization admin revoked a member's trusted devices and signed the member out of all active sessions. Other security-control types are worth including. `org_ip_restriction_created`, `org_ip_restriction_updated` and `org_ip_restriction_deleted` track IP restrictions. `org_magic_link_second_factor_toggled` tracks the magic link second factor being toggled. `org_purview_sensitivity_label_updated` records a Microsoft Purview sensitivity label being added to or removed from the organization's list of blocked labels.

```http
GET /v1/compliance/activities?activity_types[]=org_user_trusted_devices_revoked&activity_types[]=org_ip_restriction_updated
```

The `activity_types[]` filter cannot be used together with `exclude_activity_types[]`.